**`DELETE /v1/organizations/plugins/{plugin_id}`**

`DELETE /v1/organizations/plugins/{plugin_id}` in the Claude Enterprise Plugins API permanently deletes a plugin, every version it holds and their files. It requires an Enterprise Admin API key with the `write:plugins` scope. Deletion cannot be undone, and a single version cannot be deleted. The response has type `plugin_deleted` and includes `plugin_id` and `id`. In the Python SDK:

```python
import anthropic

client = anthropic.Anthropic()

deleted_plugin = client.organization.plugins.delete("plugin_01Hq3vX8kZcN2mB7pR4tY9wL")

print(f"plugin_id: {deleted_plugin.plugin_id}")
```